Once her plugin's checks no longer call any shell scripts, Mei-Ling, a contractor tidying a client's Claude Code plugin before handover, has three unused files left in a folder and no idea where they belong.

The complete example in the plugin-dev hook migration guide (anthropics/claude-plugins-official) shows this case. A sample plugin's `hooks/hooks.json` is switched from command hooks, which run scripts, to prompt hooks, which hold natural language criteria for an LLM. The old scripts `validate-bash.sh`, `validate-write.sh` and `check-tests.sh` sat directly in `scripts/` before the migration. Afterward they live at these paths:

```
scripts/archive/validate-bash.sh
scripts/archive/validate-write.sh
scripts/archive/check-tests.sh
```

The guide marks the folder "Archive or delete", so deletion is the alternative. Its reason for archiving is that the old logic may need to be referenced later. The manifest `.claude-plugin/plugin.json` stays where it was.